The people-report skill in Anthropic's human-resources plugin, published in the knowledge-work-plugins repository, gives three productivity metrics: revenue per employee, span of control efficiency, and time to productivity for new hires. With three entries, productivity is the shortest of the skill's key metric categories, since retention, diversity and engagement each list four.